**I've got sessions starting with just an agent and an environment in Claude Managed Agents. What else can I set at creation time?**

Past the required `agent` and `environment_id`, the CreateSession body in the Managed Agents beta can carry seven more fields. `title` is a string, and `metadata` holds key-value pairs. `async_tools` is written as `{"type": "enabled"}`. `resources` lists things such as a GitHub repository to mount. `initial_events` sends events as the session is created, `vault_ids` supplies vault credentials, and `budget` caps the session's list-priced spend.

```json
{
  "agent": "agent_abc123",
  "environment_id": "env_abc123",
  "title": "Auth review",
  "async_tools": { "type": "enabled" },
  "metadata": { "key": "value" }
}
```